**Do I need a custom reader type to label my upload as JSON?**

*My local file is `/tmp/export-1.tmp`, but I want it uploaded as `inventory.json` with a JSON content type. I was about to write a wrapper struct in Go.*

Skip the struct, because the Anthropic Go SDK has a helper for this. `anthropic.File()` takes a reader, a file name and a content type, in that order:

```go
file, err := os.Open("/tmp/export-1.tmp")
if err != nil {
	panic(err)
}
defer file.Close()

fileMetadata, err := client.Files.Upload(context.TODO(), anthropic.FileUploadParams{
	File: anthropic.File(file, "inventory.json", "application/json"),
})
if err != nil {
	panic(err)
}
fmt.Println(fileMetadata.ID)
```

The call returns file metadata that includes an `ID`. The reader doesn't have to be a file on disk: `strings.NewReader("my file contents")` can be wrapped the same way.